A solo developer runs a language flashcard service whose connector has a Community listing. She wants learners to create accounts with their Claude login as they add it, and she is about to start on the server code.

The listing needs attention first. Sign-up with Claude from a connector, which is in beta, calls for a Verified listing, and a Community listing does not qualify. The Verified listing has to satisfy two further conditions: it is published, and it has one server address. An unpublished draft falls short, as does a listing with more than one address. Her prerequisites are therefore to obtain a Verified listing for the flashcard connector, publish it, and check that it names a single server address.